**Claude Models on Google Cloud (Anthropic managed). Compliance API: role, toggle, auth, path?**

The role is the `roles/claude.admin` IAM role. Holding it, open the Claude Console from the Google Cloud console, go to the Compliance page, and turn on the **Compliance API** toggle.

For authentication, use Google Cloud credentials. You don't create a Compliance Access Key or an Admin API key on this platform.

To read the Activity Feed, take the base URL without the workspace and append this path:

```
/v1/compliance/activities
```

Leave the workspace out of the base URL when you assemble the request.